`user.message` events from your client can influence permission decisions in Claude Managed Agents (beta). Under the `auto` permission policy, they can lead the server to allow a tool call that it would otherwise deny. A subagent's session thread contains nothing that counts as your intent, for two reasons: your client posts no messages on that thread, and the messages that the primary thread's agent sends to the subagent don't count.